A contractor is wrapping a client's older tunnel tooling in a small command-line helper. He has sketched flags for filters, names and a JSON payload, and wants to know which inputs the lookup of a tunnel's secret really needs.

Very few. The Claude Admin API's Reveal Tunnel Token endpoint, `POST /v1/organizations/tunnels/{tunnel_id}/reveal_token`, returns an MCP tunnel's connection token and takes one path parameter: `tunnel_id`, a string holding the ID of the Tunnel. Its listed headers are `anthropic-version`, an optional string, and `anthropic-beta`, an array of beta values. His helper can therefore accept the tunnel ID as its single argument and set the headers itself.

Since the endpoint is deprecated, existing integrations send `anthropic-beta: mcp-tunnels-2026-05-19` during the migration window, after which it will be removed. New integrations should use `/v1/tunnels` on the Claude API.